**Image pushed. What's left?**

*`cma-filesync` is in our registry. Self-hosted Claude Managed Agents, sandboxes on Kubernetes. How do I finish enabling file copying?*

First confirm that all sandbox images were built with your release's scripts and `ant` version, or new pods can't run sessions. Then do the following for each environment.

In its sandbox values file, set `sandbox.files.enabled` to `true` and make `sandbox.workspace.size` fit a session's attached files, outputs, and working directory. Next, upgrade the chart from the top directory of the release archive:

```bash
helm upgrade cma kubernetes/chart --namespace cma -f cma-values.yaml --wait
```

Substitute that environment's release name, namespace, values files, and any `--set` options. Test with a fresh session, because sessions that already have a sandbox don't get copying. The Files API is in preview on self-hosted servers.